**Questions and answers: connecting Claude Code to things outside your codebase**

*What is an integration for?*
An integration lets Claude Code work with services that are outside your codebase, such as a browser, a pull request workflow, or a project tracker.

*A site I need to automate has no API. Can Claude Code still operate it?*
Yes, through the Chrome integration. It controls your browser and uses the sessions in which you are already logged in. Automating sites without an API is one of its three main uses, alongside filling forms and testing web apps.

*I want each pull request checked before a colleague spends time on it. What does that?*
Code Review is the integration for this. It reviews every PR automatically, with the aim of catching bugs ahead of human review.

*My team keeps specifications in Notion and tickets in Linear. How does Claude Code reach them?*
Use MCP servers or connectors. They cover services that have no listed Claude Code integration, and they can connect almost anything. Linear, Notion, and Google Drive are examples.

*Does that extend to services my company built?*
It does. Your own internal APIs can be connected by the same means.

*How do I choose between Chrome and an MCP server or connector?*
Look at how the target is reached. A site with no API, a form to fill, or a web app to test points to Chrome. A service such as Google Drive or an internal API points to an MCP server or a connector.